In an Anthropic-hosted environment, Claude's fetch tool, API requests on GitHub and Git operations on GitHub are excluded from how Claude Tag applies a Bundle's credentials. Outside those cases, a session using a Bundle can send requests of any HTTP method to a credential's hosts and paths, and Claude Tag attaches the credential to them. That access begins once the credential is added through the beta Create Bundle Credential endpoint.